A request that creates an environment in the Claude API can declare the beta version it wants to use, and it can name more than one because the value is an array. The value `managed-agents-2026-04-01` is the one in Anthropic's example for this beta endpoint, and it travels in the `anthropic-beta` header. That header is optional on `POST /v1/environments`, as are the two string headers beside it, `anthropic-version` and `anthropic-workspace-id`.

```bash
-H 'anthropic-version: 2026-10-21' \
-H 'anthropic-beta: managed-agents-2026-04-01'
```